**My dispatcher stamps `status: "running"` on every result that isn't instant, including the answer to a wait call. Is that a problem?**

Yes. In the Messages API, async calls are limited to custom tools that the request defines. The wait tool isn't a custom tool, and neither is the bash tool, so their calls can't be async. A running result for one of them produces a 400 `invalid_request_error` containing `only when the call's tool is a custom tool that the request defines`.

To repair the conversation, replace that call's results in `messages` with one final result, sent once the tool has finished, as for any ordinary tool call. Then change the dispatcher so that it uses the running status only for calls to custom tools defined in the request.